**Q: IPv4 addresses map into IPv6, so can't I just put `::/0` in srt's `deniedResolvedAddresses` and cover both families in one line?**

Don't rely on that. In Anthropic Sandbox Runtime (srt), `network.deniedResolvedAddresses` holds the extra addresses and CIDR ranges that allowed hostnames must not resolve to, and IPv4 and IPv6 ranges should be listed separately. An IPv6 range broad enough to cover the IPv4-mapped block (`::ffff:0:0/96`), such as `::/0`, matches IPv4 answers on some runtimes but not on others, so it cannot be trusted to deny IPv4. Write the IPv4 ranges you want denied, such as `10.0.0.0/8`, as their own entries next to the IPv6 ones, such as `fc00::/7`.